Anthropic's example intent taxonomy for routing support tickets with Claude has two levels: twelve user intent categories, which describe what a customer wants, and three or four subcategories under each. Account management includes password resets and billing inquiries. Technical issue includes software bugs and performance problems. Order-related includes returns and exchanges, along with order status inquiries, shipping information and order modifications.